**Q: I just installed the Common Room plugin for Claude. What does its account-research skill do, and what should I type to get it going?**

The account-research skill researches a company using Common Room data, and that includes companies not yet in your workspace. It belongs to the partner-built Common Room plugin in Anthropic's knowledge-work-plugins GitHub repository. Its listed triggers include "research [company]", "tell me about [domain]", "pull up signals for [account]", "what's going on with [company]", "what's the tech stack at [domain]", "who's on the buying committee at [company]" and "who are we missing at [company]". You don't have to memorize these phrases, because the skill is also meant to trigger on any account-level question.